**Why agent transcripts stay until you delete them**

A session transcript that remains in place until someone deletes it is expected behavior in Claude Managed Agents, where a session is a stateful resource. That persistence is why the feature falls outside zero data retention (ZDR) eligibility, apart from self-hosted Managed Agents under Legacy ZDR. Whether you use the Claude API, Amazon Bedrock, Claude Platform on AWS, or Claude Models on Google Cloud (Anthropic managed), the feature has beta status. The header value that identifies this beta is `managed-agents-2026-04-01`.